# Worked example: a slow video-transcoding tool with async tools

A developer gives Claude a custom tool that transcodes video and takes several minutes per call. Async tools, which Anthropic launched on the Messages API on December 9, 2026, let the conversation move forward during that time.

**Step 1: confirm model support.** Support depends on the platform and the model. On the Claude API, the developer's code looks up the chosen model in the Models API and reads `capabilities.async_tools.supported`. At launch, getting the types for async tools required updating to the latest SDK version.

**Step 2: declare the wait tool.** The launch introduced a wait tool, which the developer lists in `tools` next to the transcoder. A model that supports async tools calls it when it has nothing else to do or say until a result arrives.

**Step 3: answer immediately.** When Claude calls the transcoder, the application starts the job and replies at once with a `tool_result` block whose `status` is `"running"`. Claude keeps working, for example on the video's description.

**Step 4: deliver the result.** After transcoding finishes, the application sends the tool's result.

**The same idea in Claude Managed Agents.** Async tools for Managed Agents launched on the same date, in beta. The agent can keep working and respond to messages while its tool calls run. The developer turns them on when creating a session:

```json
{"async_tools": {"type": "enabled"}}
```

This setting changes how the client answers tool calls, so an existing Managed Agents client needs review before it is switched on.